**Auditing workflows against a team's own policies**

Teams that want their GitHub Actions workflows audited for security vulnerabilities can use the policies already written in their CLAUDE.md files as the standard to check against. Anthropic says, in the security chapter of "Scaling agentic coding across your organization", that this audit is something a team can configure in Claude Code. It takes the form of a slash command named `/security-review`.